**Q: So `on-work.sh` in the claude-quickstarts `openshell/` demo logged `is in Error and cannot be stopped: deleting it, /workspace included`. Why would it delete my sandbox, and can the session go on?**

NVIDIA OpenShell can neither start nor stop a sandbox in the `Error` state, so the script deletes it. You may also see `is in Error, deleting it` on the next work item. Whether the session continues depends on which of two things happened.

If the sandbox's main process (`sleep infinity`) died, most likely killed by the agent, which runs as the same user, the session's next message gets a new sandbox with an empty `/workspace`.

If `sandbox create` failed after the gateway accepted it, for example on an image it cannot pull, the session is stuck. Fix the image and create a new session.